**Q: My Zoom Video SDK bot will run on a headless Linux server. I assume it can't do audio unless the machine has a physical sound card?**

That assumption is mistaken. For headless Linux, meaning a machine with no soundcard, the video-sdk/linux skill in the partner-built Zoom plugin (anthropics/knowledge-work-plugins) uses virtual audio. It creates a `ZoomVideoSDKVirtualAudioSpeaker` with `new` and assigns it to the `virtualAudioSpeaker` field of the `ZoomVideoSDKSessionContext`. The assignment comes before the call to `joinSession`:

```cpp
// For headless Linux - use virtual audio
ZoomVideoSDKVirtualAudioSpeaker* vSpeaker = new ZoomVideoSDKVirtualAudioSpeaker();
session_context.virtualAudioSpeaker = vSpeaker;

IZoomVideoSDKSession* session = video_sdk_obj->joinSession(session_context);
```

The skill's prerequisites also list installing `pulseaudio` as an option, but they mark the virtual audio speaker/mic in code as the recommended route.